**Handover note: our two-repository Claude Managed Agents session and its GitHub tokens (Ruby SDK)**

You are taking over a Ruby service that starts Claude Managed Agents sessions through the beta `client.beta.sessions` calls. Our agent works on the frontend and the backend together, so each session mounts both repositories. The array below is what we pass as `resources:` when creating a session.

```ruby
resources = [
  {
    type: "github_repository",
    url: "https://github.com/org/frontend",
    mount_path: "/workspace/frontend",
    authorization_token: "ghp_your_github_token"
  },
  {
    type: "github_repository",
    url: "https://github.com/org/backend",
    mount_path: "/workspace/backend",
    authorization_token: "ghp_your_github_token"
  }
]
```

There is one hash per repository. Apart from `type`, each gives the address (`url`), the mount location (`mount_path`) and a GitHub token (`authorization_token`). We use one token value for both, and it is still written out in each entry.

When a new token is issued, a session that already exists can be given it in place. The update needs the ID of the mounted resource, which you get by listing. With a single repository, `listed.data.first.id` is the short way to read it. We have two, so print the entries first, skipping memory stores because they carry no `id`:

```ruby
listed = client.beta.sessions.resources.list(session.id)
listed.data.each { |entry| puts "#{entry.id} #{entry.type}" unless entry.type == :memory_store }
```

Then send the new token for the chosen resource. Its ID is the positional argument, and the session is named by keyword:

```ruby
client.beta.sessions.resources.update(
  repo_resource_id,
  session_id: session.id,
  authorization_token: "ghp_your_new_github_token"
)
```

The call addresses one resource ID, so we run it once for each repository.